An email to Anthropic sits half-written on the screen of a CTO whose company sells a maintenance-manual assistant to factories. The Google Cloud projects are already linked, and the draft lists only their project IDs.

Approval as a platform for Enterprise Frontier Safeguards (EFS) on Claude models on Google Cloud (Google managed), in beta and called Preview by Google Cloud, comes from the company's Anthropic account team. The request should state the organization's name, say whether the company will use its own encryption key, and give the project number of each project that will call Claude with EFS. This command prints the number for a project ID:

```bash
gcloud projects describe PROJECT_ID --format='value(projectNumber)'
```

When the account team asks, the company accepts the EFS terms for customer use.